# Five questions for whoever owns your identity provider

Setting up Workload Identity Federation for the Claude API depends on how your identity provider (IdP) behaves. Ask its owner these questions before registering an issuer and a federation rule.

**Is a standard OIDC discovery document available on the public internet?** If so, the default `jwks.type`, `discovery`, applies, and Anthropic reads `<discovery_base or issuer_url>/.well-known/openid-configuration`. EKS, GKE, Cloud Run, GitHub Actions and Entra ID are among the managed providers that support it.

**Who operates the issuer?** Managed IdPs typically publish new signing keys in advance without intervention. For a self-managed Kubernetes cluster, a SPIRE OIDC discovery provider, or an Okta custom authorization server with a configured rotation schedule, have the owner confirm that keys appear before first use.

**How long is a new key published before it signs anything?** The answer should be 15 minutes or more, which avoids failures while Anthropic's cached JWKS (the IdP's public key set) refreshes. The outgoing key must stay listed until its tokens have expired.

**Do tokens include `jti`?** Such a token can be exchanged once. The workload needs a newly minted one per exchange, because a retry with the same JWT, or a refresh that rereads an unrotated token, is denied and shown as `jti_reused` in the Claude Console's authentication history.

**What exactly do `sub`, `aud` and other claims contain?** The rule's `subject_prefix` is compared case-sensitively with `sub`, exactly unless it ends in `*`, which makes it a prefix match. The `audience` value must match `aud` exactly, or one element when `aud` is an array. Each `claims` key is checked against the top-level claim of that name.